Noah added a "Generate report" button to an internal tool for his accounting team. Colleagues click it, see nothing after twenty seconds, and assume that it has frozen.

A wait of that length is normal when Claude Skills build Office files through the beta Skills API. The Claude Cookbook notebook "Claude Skills for financial applications" (October 15, 2025), which uses the Anthropic Python SDK with `claude-sonnet-5-5`, puts a simple 2-sheet dashboard from the Excel Skill (`xlsx`) at about 1-2 minutes. It gives the same 1-2 minute estimate for a 4-slide executive presentation from the PowerPoint Skill (`pptx`). These figures are estimates for those two examples.

Noah can do what the notebook does and announce the wait before sending the request:

```python
print("Creating financial dashboard Excel file...")
print("Generation time: 1-2 minutes")
```

In his tool, the same text goes next to the button while the file is being generated.